**Learner workbook download: where, and what file types?**

Open the learner workbook page in the AI Fluency for pK-12 Train the Trainer course on Claude Academy and scroll to the bottom of the workbook. The download buttons are there, and they offer two formats: an HTML file and a PDF. The HTML file is a fillable copy, and the PDF is meant for printing. Trainers are asked to try the workbook on the page themselves before using those buttons, so do your own run-through first and then download the format you want to give your learners.